# Incident note: the session capped at forty cents

**Context.** A Rust service starts Claude Managed Agents sessions (beta) through the Anthropic Rust SDK. Each session is meant to carry a budget, which is a spending cap, of $40.

**What was noticed.** An engineer reading the session-creation code found this line:

```rust
let cap = BetaMonetaryAmount::builder().amount("40").currency(BetaCurrency::Usd).build();
```

**Cause.** The author read the amount as dollars. A Managed Agents budget amount counts cents: `"2500"` caps a session at $25.00 and `"500"` caps it at $5. The string `"40"` therefore meant $0.40. The rest of the line was right, since `BetaMonetaryAmount::builder()` takes the amount as a string and `BetaCurrency::Usd` for US dollars.

**Fix.**

```rust
let cap = BetaMonetaryAmount::builder().amount("4000").currency(BetaCurrency::Usd).build(); // $40.00
```

**A rejected proposal.** One teammate suggested creating sessions without a cap and attaching one in a later step. That cannot work, because a budget can't be added after the session is created. The cap has to be on the parameters before the create call:

```rust
let params = SessionCreateParams::builder()
    .agent(&agent_id)
    .environment_id(&environment_id)
    .build()
    .budget(BetaManagedAgentsBudget::limit(cap));
let session = client.beta().sessions().create(params).await?;
```

**Second finding.** The service logged a trace link for each session in this form:

```rust
println!("Trace: https://platform.claude.com/workspaces/default/agents/sessions/{}", session.id);
```

The `default` segment is correct only when the API key is in the Default workspace. This service's key belongs to another workspace, so the team replaced `default` with that workspace's ID and kept `session.id` at the end.